**Q: A colleague told me that Claude prompt cache hits are "2-10x faster." Is that figure measured?**

The 2-10x range is how the Claude Cookbook prompt caching tutorial (August 14, 2024) describes a call that reads from an existing cache, meaning a request that reuses context stored by an earlier `cache_control` call. The tutorial's own single-turn measurement landed just below that range. Running `claude-sonnet-4-5` on the ~187,000-token text of Pride and Prejudice, the uncached call took 6.86 seconds and the cache-reading call took 3.66 seconds, which works out to 1.9x. Keep the two numbers apart when you quote them: 2-10x is the tutorial's general description, and 1.9x is what that run recorded.